Two keys were registered through the API for a podcast-publishing agent, and they act differently. The hosting key gets filled in wherever the agent's script puts it, while the transcription key works in headers only. The developer never wrote `false` anywhere.

Creation defaults on Claude Managed Agents explain it. For a vault's `environment_variable` credential, `injection_location` says whether the secret is substituted into request headers, the body or both. On an API create:

- Leaving `injection_location` out entirely enables both header and body.
- Supplying the object sets every omitted field to `false`.

The hosting credential had no such object. The transcription credential was created with this, which yields a header-only credential:

```json
"injection_location": { "header": true }
```

To get both locations, omit the field or write `{"header": true, "body": true}`. These rules cover creation through the API; updates merge fields, and the Console defaults to header-only.